Amazon Q in Connect is the AI-driven customer service assistant offered by Amazon Connect, and it is powered by Claude. Anthropic's case study on the product describes two groups that it serves. The first is customer service agents, who need real-time support to resolve complex issues. The second is end-customers, the people contacting a business for help, who want immediate self-service across voice and digital channels.